The graphical request tool on a developer's second monitor shows an empty box labeled "token". He is building a crop-rotation advisor for small farms and likes to tweak Claude API requests in that tool. So far he has authenticated only through `ant`, the Claude API's command-line tool, using `ant auth login`, and he has nothing to put in the box.

The CLI can hand him the value:

```bash
ant auth print-credentials --access-token
```

This command outputs an access token that other HTTP clients can use. The token belongs to the active profile, so it is worth running `ant auth status` first to confirm the organization and workspace he is logged in to. In the request tool, he sends the token in the `Authorization` header as a bearer token. The `x-api-key` header is only for API keys and is the wrong place for it.